The `idp_hint=claude` case applies when a person isn't logged in to your product and Claude's authorization request includes that parameter. In connector sign-up with Claude (beta), your authorization server has two ways forward. It can send its sign-in request immediately, which redirects the browser to Claude's approval page, or it can first show an optional page with a single button that uses an allowed phrase. Each saved request gets only one action on the parameter, which rules out a redirect loop.